`repositories` and `read_only_repositories` are the two body parameters of Update Bundle Repositories, the beta Claude API endpoint that sets a Claude Tag Bundle's GitHub access. Both are optional, and each one carries the whole replacement list. `repositories` covers write access and takes entries in the forms that a read of the Bundle's repositories returns. `read_only_repositories` covers read-only access, and each entry that the update adds to it has the form `owner/repo`. Neither list is sensitive to order or letter case.